Summer interns leave an agricultural equipment maker each August, and the autumn cohort can't be invited to Claude Enterprise (claude.ai) because the purchased seats are still taken. The developer of the internship portal wants each end date to free a place.

The Claude Admin API's `DELETE /v1/organizations/users/{user_id}` fits: it removes the member from the organization and returns any purchased seat they occupied to the organization's pool. The portal's Enterprise Admin API key needs the `write:members` scope.

Two exceptions apply. A member holding an administrative role (`owner`, `membership_admin` or `primary_owner`) can't be removed through this endpoint. If the company's identity provider manages membership through SCIM provisioning, removals return 400, and the intern can be removed only in the identity provider.